Picture a Claude API prompt with a fixed product manual followed by a block of per-request context, where the second block carries `cache_control`. The manual is the same every time, but no request ever wrote a cache entry that ends at the manual. Each entry ended at the changing block, so the prefix hash never matches. Timestamps and incoming messages cause the same failure. Two properties of prompt caching are responsible: writes happen only at the breakpoint, and the lookback finds only entries written at earlier requests' breakpoints.